When the same instructions should be available to Claude across many tasks, they can be packaged once with metadata and, optionally, scripts, and Claude applies the package automatically wherever it is relevant. Claude Platform calls such packages Agent Skills. For PowerPoint, Excel, Word and PDF files, Anthropic supplies pre-built Agent Skills. A package that you author and upload to your own workspace is a Custom Skill.